Every post from a small furniture maker's account has started to sound the same, and he keeps reusing one image shape on every platform. He is looking for a model of a more varied month.

The posting calendar in the canva-creator skill's worked example, from Anthropic's small-business plugin, offers one. It matches asset type, meaning the format of the design, to the channel: square posts for Instagram feed, landscape posts for Facebook feed, and story assets, listed as "Story (16:9)", for Instagram stories. It also changes the caption angle from row to row. For the sample boutique, the first six rows cover product intro, social proof, offer urgency, education ("3 ways to style the linen midi"), brand story (how the dresses are made) and lifestyle ("your Saturday, sorted").